**When your cloud account knows a model by another name**

On Claude Models on Google Cloud (Google managed), an account might carry `claude-haiku-4-5` as `claude-haiku-4-5@20251001`. Microsoft Foundry might serve `claude-opus-5-6` from a deployment called `team-a-opus`, and Amazon Bedrock might have it as `us.anthropic.claude-opus-5-6`. A self-hosted Claude Managed Agents server handles all three cases with one optional setting, `model_id_overrides`, which pairs the Claude API ID with the provider's name for that same model.

```yaml
inference:
  provider: vertex
  region: us-east5
  project_id: my-project
  model_id_overrides:
    claude-haiku-4-5: claude-haiku-4-5@20251001
```